`if mode is None: label = "automatic"` looked like a safe shortcut in a theater company's internal status page. Then the box office reported that Claude answers there only when called by name, although the page says otherwise.

The shortcut misreads the Claude Tag API (beta, header `experimental-claude-tag-2026-10-21`, available only to Claude Enterprise organizations). A `null` `reply_mode` means that the channel stores no reply mode, and a read with `include_inherited` set to `true` reports its source as `{"type": "default"}`. That doesn't guarantee `automatic`. If a person chose a mode in Slack that wasn't stored, for example before the channel was set up, that mode still applies, and a later read can return it in place of `null`.

The page should label `null` as "not stored." To get a known value, the developer can store a mode such as `{"type": "automatic"}` on a channel that can hold one.